ZDR, short for zero data retention, is an organization setting that makes the Claude API return a 400 on every request to Claude Fable 5, 5.1 and 5.2, Claude Mythos 5, 5.1 and 5.2, and Claude Opus 5.6. Retention shorter than 30 days has the same effect. Claude Opus 5.6 is the one with an exception, for organizations that are authorized. Editing the payload does not help. The organization can choose to turn retention on, or the request can use a model without the requirement:

```json
"model": "claude-opus-5-5"
```